**Which beta flags for the agentic search benchmark harness?**

Two. The June 25, 2026 Claude Cookbook harness for reproducing Claude's DeepSearchQA and BrowseComp scores enables these Messages API betas in Python:

```python
BETAS = [
    "compact-2026-01-12",
    "task-budgets-2026-03-13",
]
```

The first, `compact-2026-01-12`, is for server-side compaction, where the API summarizes the conversation history once it reaches a trigger threshold and the agent continues from that summary. The second, `task-budgets-2026-03-13`, is for task budgets, which set a total token allowance for the task. Both features are beta. The harness pairs them with programmatic tool calling, tests `claude-sonnet-5-5`, and requires `anthropic` version 0.111.0 or later.